An infrastructure engineer empties the host allowlist as a test and is surprised when Claude still reads an internal wiki page. His company runs Claude Desktop on third-party (3P) with Web Fetch routed through its own MCP server, using this line in the server's `managedMcpServers` entry:

```json
"replacesBuiltinTools": { "WebFetch": "fetch_page" }
```

Nothing looks different on the surface, because Claude and users still see Web Fetch in the Claude and Code tabs. The requests, however, come from the server. It decides which hosts it reaches, including private addresses and redirect targets. Neither the egress allowlist `allowedEgressHosts` nor the sandbox limits these fetches, even while the list is unset or empty. To keep the wiki out of reach, he puts the host and redirect checks in the server itself.